**Direct links from `SKILL.md`**

A direct link from `SKILL.md`, the main file of an Agent Skill, places a reference file one level deep, and every reference file in the Skill should have one. The reason is how Claude might treat a file that it reaches through another referenced file: it might preview the content with a command like the one below instead of reading everything, which leaves it with incomplete information. Linking straight from `SKILL.md` ensures that Claude reads complete files when it needs them.

```bash
head -100
```